The parent organization is the unit against which Anthropic's Compliance API counts requests. Each parent organization gets 600 requests per minute, and that single allowance is shared across every key, every linked organization and every `/v1/compliance/*` endpoint. Creating a second key, sending some traffic on behalf of another linked organization or moving work to a different compliance endpoint leaves the total unchanged. The remote session endpoints also carry a second request budget on top of this shared one, while the local session endpoints do not.